**Q: In my Zoom Video SDK app on Linux, I join the session first and attach my event listeners afterwards. That's the normal sequence, isn't it?**

It's the reverse of what the Video SDK Linux preflight runbook specifies. That runbook, included in the partner-built Zoom plugin in Anthropic's knowledge-work-plugins repository, registers listeners in the first step, before the token and the join. Its lifecycle order is:

1. Initialize the SDK client/context and register event listeners.
2. Generate or fetch the session token from the backend.
3. Join the session and establish media streams.
4. Handle participant, media and control events during the active session.

Order is worth checking if your media misbehaves. The runbook names a listener binding/order issue as one likely cause of stuck media state, alongside a permission or device problem.